**Which part of the client handles bulk jobs?**

*Autocomplete in my editor shows a lot of properties on the Anthropic client. I'm using `@anthropic-ai/sdk` in Node and want batch processing. Do I install a second package?*

No extra package is needed. The Anthropic TypeScript SDK puts batch processing under `client.messages.batches`, nested inside the same `messages` object that you use for single requests. Two methods there cover the basic flow. `create()` submits a Message Batch, which is an array of Messages API requests sent together. `results()` reads the batch's output, and you call it only after processing is finished, meaning `processing_status` is `'ended'`.

```typescript
const batch = await client.messages.batches.create({
  requests: [
    {
      custom_id: "faq-1",
      params: {
        model: "claude-opus-5-6",
        max_tokens: 1024,
        messages: [{ role: "user", content: "Define latency." }]
      }
    }
  ]
});
// later, once processing_status === "ended":
const results = await client.messages.batches.results(batch.id);
```